To put a contract issue before an approver, the drafted message pairs an exact quote from the contract with a quote from the team's playbook. It also carries a sentence of deal context, a plain-English paragraph covering the counterparty's ask, why it falls outside the standard and the real risk, then options, a short recommendation, a decision date when a deadline exists, and a link to the full review memo. A header above lists the recipient, the urgency, and the channel (Slack, email or meeting, as the practice profile CLAUDE.md specifies). This is the template of the escalation-flagger skill in Anthropic's claude-for-legal commercial-legal plugin.